**Approval lost under heavy file activity**

With many file operations running simultaneously, Claude Code can evict the approval record for a path before the tool that needed it has acted. Claude Code then refuses the operation, and trying again puts the path through a new permission check. Claude sees the refusal in the tool result as `its permission check expired before it ran (too many concurrent file operations). Retry.`